**Is there one place in Claude Code where I can see everything a session has going on in the background, including loops and scheduled jobs?**

Use `/tasks`. Claude Code 2.1.329 extended that screen to list the session's scheduled tasks, its `/loop` wakeups, the goal and the forks of the current conversation. To stop one of those entries, press x; Claude Code asks first and then stops it.

The same release changed how background work is counted. The `/tasks` header and the background count in the footer became one number, and that number covers shells, monitors, MCP calls, agents, workflows and scheduled tasks together.